The block below disables the advisor (a model consulted mid-turn) on a Claude Managed Agents (beta) agent of type `multiagent_20261001`, but it should not be sent to an agent still on the older `coordinator` type.

```json
{"type": "multiagent_20261001", "advisor": {"type": "disabled"}}
```

A change of type replaces the whole `multiagent` block. The agent's `agents` list is dropped, and `subagents` and `workflows` take their defaults, which are on.